Logging traffic, applying custom retry logic, annotating requests, and routing declined requests to a fallback model have something in common: each cuts across many Claude API calls instead of belonging to one call site. In the Anthropic SDK, the place for such concerns is middleware, the hook that surrounds the HTTP client's sending of a request and receipt of the response.